Before building a "find me a venue" feature, an event-planning startup sketches the steps: pull the full venue list for a city, keep those that seat 200, then check availability and catering for each one left. The team needs to decide how Claude should drive these tools.

Two signs point to programmatic tool calling (PTC) over standard tool use on the Claude API: many sequential tool calls, or large intermediate results that should be filtered before they hit the context window. Either is enough, and this feature has both.

Under standard tool use, each call is a round trip that adds latency and puts its whole result into Claude's context. Under PTC, Claude writes code that invokes the tools as functions in the code execution container, trims the venue list there, and gets back only the final shortlist.